Late in a debugging session, Felix, a freelance developer working for a florist's ordering service, wants a quick look at one stored note from his terminal. He has an Anthropic API key, the store's ID, and the note's ID, and no wish to write a program for a one-off check.

A single curl call to the Claude API's beta Retrieve a Memory endpoint does it:

```bash
curl https://api.anthropic.com/v1/memory_stores/$MEMORY_STORE_ID/memories/$MEMORY_ID \
    -H 'anthropic-version: 2026-10-21' \
    -H 'anthropic-beta: agent-memory-2026-07-22' \
    -H "Authorization: Bearer $ANTHROPIC_API_KEY"
```

Felix sets `MEMORY_STORE_ID` to the `memstore_...` value, `MEMORY_ID` to the `mem_...` value, and `ANTHROPIC_API_KEY` to his key, which travels as a bearer token. The reply is a `BetaManagedAgentsMemory` object, a text document at a path in the store. Its `content` is included because retrieve operations default to `view=full`.